`url_sources` is an optional attribute of the `web_fetch` config in the Anthropic Terraform provider's `anthropic_beta_bedrock_agent` resource. It sets which sources contribute URLs that the tool may fetch, through the optional nested attributes `client_tool_results`, `server_tool_results` and `user_input`. Omitting `url_sources` allows every source, which is the case in the configuration below.

```terraform
tools = [{
  agent_toolset_20260401 = {
    configs = [{ web_fetch = { enabled = true } }]
  }
}]
```